`instanceof` errors that mention Observable are a common failure in the copilot-kit-ag-ui finance assistant quickstart in anthropics/claude-quickstarts. Their cause is duplicate copies of `rxjs` in the dependency tree. The project's `package.json` pins one `rxjs` version through `overrides`, and reinstalling from the workspace root makes that pin apply, which fixes the errors.